**Productised (Claude marketplace plugin)**

Productised is a plugin that appears in the Claude marketplace on claude.com, where it carries the tagline "AI-Powered Inbound for Claude". Its listing describes it as a way to create, edit and manage AI-powered lead magnets and outcomes directly from Claude. That description of what the plugin does is the listing's own claim.